**Q: I've never set up GitHub Actions variables before. How do I make `agent-builder.yml` from Anthropic's riv2025-long-horizon-coding-agent-demo point at my own runtime and region?**

LEARNINGS.md in this archived AWS re:Invent 2025 demo recommends repository variables, which you create under `Settings → Variables → Actions`. Move `AGENTCORE_AGENT_ID`, your AWS Bedrock AgentCore runtime ID, into one and reference it as `${{ vars.AGENTCORE_AGENT_ID }}`.

Next, replace `AWS_REGION: us-east-1` with `AWS_REGION: ${{ vars.AWS_REGION }}`, and replace `--region us-east-1` with `--region ${{ vars.AWS_REGION }}` (or `${{ env.AWS_REGION }}`). Finally, build the ARN in the `invoke_agent.py` call from variables, with `AWS_ACCOUNT_ID` holding your AWS account number:

```bash
--agent-arn "arn:aws:bedrock-agentcore:${{ vars.AWS_REGION }}:${AWS_ACCOUNT_ID}:runtime/${{ vars.AGENTCORE_AGENT_ID }}"
```